An agent that translates product catalogs already has several background jobs open in one session. It tries to start one more, and the developer, Wen, never sees the new job begin or end. His monitor watches only for jobs that finish, so it stays silent.

In the beta Claude Managed Agents API, these jobs are workflow runs, and a session has a limit on open runs, meaning runs that have not ended. When the session is at that limit, no run is created, and the error type is `max_workflow_runs_error`. Only the `workflow_run.error` event carries this type, so a monitor limited to `workflow_run.status_ended` misses it. Wen adds this query:

```bash
curl -G https://api.anthropic.com/v1/sessions/$SESSION_ID/events \
    --data-urlencode 'types[]=workflow_run.error' \
    -H 'anthropic-version: 2026-10-21' \
    -H 'anthropic-beta: managed-agents-2026-04-01' \
    -H "Authorization: Bearer $ANTHROPIC_API_KEY"
```